`inferenceBedrockRegion`, `inferenceBedrockBearerToken`, `inferenceBedrockBaseUrl`, `inferenceBedrockProfile` and `inferenceBedrockAwsDir` are string MDM keys that configure Bedrock in Claude Desktop. In order, they hold the AWS region, AWS bearer token, Bedrock base URL, AWS profile name and AWS config directory. `inferenceFoundryResource` and `inferenceFoundryApiKey`, also strings, hold the Azure AI Foundry resource name and API key. All seven were in the baseline managed configuration listed under Claude Desktop v1.3036.0 (2026-04-16).